In one measured migration of a Claude app, the pass mark for cheaper model and effort settings was deliberately placed higher than the baseline's mean eval score. The reasoning: one repeat scoring at or a little below that mean could equally reflect a setting that is worse than baseline, so it cannot count as proof of parity. A pass mark is therefore chosen and justified ahead of round 1, for instance as the baseline's best repeat, and never read off the baseline mean afterward. This is the pre-registered quality floor.